Elena is a freelance web developer who uses a personal account for side projects and a second account for agency work. She started a Claude Code conversation on one, signed in with the other a few days later, and now gets an unfamiliar message when she tries to pick the conversation up again.

Claude Code shows "This session belongs to another account" when the sign-in changed after the conversation started. The same dialog can read "This session belongs to another organization" or "This session belongs to another workspace". The consequence is the same for all three wordings: if Elena stays on her current sign-in, that account receives the conversation's history, including files Claude read. To use the original sign-in, she selects **Change login** and logs in to the account and organization shown in the **Started as** row.